# Two kinds of pause: budget and interrupt in Claude Managed Agents

Work in a Claude Managed Agents session (beta, header `managed-agents-2026-04-01`) can be held by the budget or by an interrupt, and each hold is released differently.

**The budget pause.** When list cost (consumption priced at public list rates) reaches the cap, the session idles with `budget_reached`. At or over the cap, it takes only events that settle work already underway: `user.tool_confirmation`, `user.tool_result`, `user.custom_tool_result` and `user.interrupt`. Anything that starts new work, `user.message` included, receives a 400 error that names those four. A tool result sent now is recorded, but it triggers no model request and the pause holds. The release is a session update that sets a new `max_list_cost` or removes the budget. Removal is permanent for that session. After an accepted update, the budget-paused work restarts without further client action, and each workflow run that the budget paused gets `workflow_run.status_running`.

**The interrupt pause.** A `user.interrupt` sent when every thread is already paused at the cap is accepted, never shows in the event list and stops no thread. It does not continue the session. It can still pause open workflow runs, as an interrupt at any other moment can. Those runs are then held by the interrupt, so a budget update leaves them paused and produces no `workflow_run.status_running` event for them.

| Held by | Released by |
|---|---|
| Budget | An accepted budget change or removal |
| Interrupt (workflow run, session at its cap) | A budget change or removal, then a `user.message` asking the agent to continue its runs |

The order in the second row is fixed, since the message is rejected until the budget has been dealt with.